**Q: Admin here. If I turn on gateway model discovery, won't developers see models in Claude Code that we've restricted?**

Not if you restricted them with the `availableModels` managed setting. Discovery, which queries your Anthropic Messages format gateway's `/v1/models` endpoint at startup, adds to the `/model` picker only those models that `availableModels` allows. A model your gateway returns stays out of the picker when that setting doesn't permit it. This also helps with troubleshooting: if a Claude model is in the gateway's response but missing from `/model`, `availableModels` is one thing to check. Discovery itself is off by default and is enabled with `CLAUDE_CODE_ENABLE_GATEWAY_MODEL_DISCOVERY=1`, in a developer's environment or through managed settings.